The `/product-performance` command belongs to Windsor.ai for Shopping Feeds, a plugin for Claude. It reports spend, clicks, conversion value and ROAS (return on ad spend) per product for the last 30 days. The report spans Google Ads Shopping and Performance Max, Microsoft Ads Shopping and Meta Ads catalog ads, and it includes free listing clicks as well.

```
/product-performance
```